**Auto-memory and `/copy` in Claude Code 2.1.59**

Auto-memory, introduced in Claude Code 2.1.59, is where Claude automatically saves useful context, and it is managed with `/memory`. That release also added `/copy`, which shows an interactive picker when code blocks are present so the user can select individual code blocks or the full response. Version 2.1.63 then gave the picker an "Always copy full response" option. Once it is selected, future `/copy` commands skip the code block picker and copy the full response directly.